**Body fields of the approve endpoint in the Claude Enterprise Admin API**

`POST /v1/organizations/spend_limit_increase_requests/{spend_limit_increase_request_id}/approve` takes a required `amount`, the new per-user limit as a non-negative integer decimal string in minor units. The admin supplies it because the member's request carries no requested amount. The optional `period` defaults to `"monthly"`. The optional `suppress_notification` defaults to `false`; when it is `true`, Anthropic doesn't email the member about the approval. The API is in public beta for Enterprise plans with usage credits enabled.

```json
{"amount": "75000", "suppress_notification": true}
```